Nurse educator Beatriz puts every statistic into a pie chart because she never knows which chart suits which number. She wants to see what a slide deck from the Claude app might look like for her wellness classes.

Claude Academy's program data example shows one. In the PowerPoint deck that Claude creates for a health nonprofit's board, program satisfaction rankings appear as a horizontal bar chart, quarterly participation trends as a line chart, and knowledge gains by program as a clustered column chart. Around those charts sit a title slide and 2024 overview with key metrics, a top performers showcase with detailed metrics, and a slide of key insights and recommendations. Beatriz can upload her class data as an XLSX or CSV file and ask Claude for a presentation covering rankings, trends, knowledge gains and insights.